AWS CLI and the `ant` CLI are the two command-line tools required of a company that wants to become an Enterprise Frontier Safeguards (EFS) platform on Amazon Bedrock and offer EFS to its end customers. The AWS CLI has a minimum version of 2.42.0. The `ant` CLI has to be signed in to the company's Anthropic organization as an Organization Admin. Having both tools ready does not open the application, which also requires permission from the company's Anthropic and AWS account teams.